Everything looks green for a furniture retailer's shopping assistant: no alert from Anthropic, and the bucket is listed as healthy. Still, an analyst notices that no new Transcripts have appeared in the bucket since Tuesday.

Claude Platform's monitoring of customer-owned storage has a blind spot here. Anthropic's daily check can pass while only the IAM roles for Transcripts and Safety Cases fail. In that case an organization webhook endpoint (beta, Claude API) might miss both `external_storage.failed` and `external_storage.recovered`, and the bucket's `status.healthy` value might not change.

This case needs a check that the retailer runs itself: watch for Transcripts and Safety Cases objects in the bucket, and alert when they stop arriving. A related limit applies to a bucket that receives only Transcripts and Safety Cases, where these events shouldn't be relied on.